**Q: Which parts of the company research get carried over into the final initiating-coverage report, and how long is each?**

Nine parts of the Task 1 company research document are reused verbatim in Task 5 (Report Assembly) of the initiating-coverage skill, in Anthropic's financial-services repository. Their word ranges are:

- Company description: 800-1,200
- Company history: 800-1,200
- Management bios: 1,000-1,400
- Products & services: 700-1,000
- Customers & GTM (go-to-market): 500-700
- Industry overview: 800-1,200
- Competitive landscape: 700-1,000
- TAM (total addressable market) analysis: 500-700
- Risk assessment: 600-900

Management bios have the longest range, while customers & GTM and TAM analysis share the shortest.